**I built a router that sends hard requests to a big Claude model and easy ones to a cheaper model. On my hardest eval cases it saved nothing. Is routing useless?**

That test could not have shown a saving. A difficulty-router evaluated on a hard subset defeats itself: every request is hard, so everything goes to the big model and you pay the routing overhead for nothing. Its savings exist only on the full traffic distribution, where easier requests can be sent elsewhere, so price it on that full frame. One caution remains even then. The savings are paper-only until you have tested the predictor, the component that judges each request's difficulty and picks the model.